**Q: Field absent versus field null in a Claude API response: how do I distinguish them in Python?**

Check `model_fields_set` on the response. The Anthropic Python SDK gives a documented response field the value `None` in two cases: the API returned `null`, or the API left the field out entirely. An `is None` test alone cannot separate them. If the value is `None` and the field's name is absent from `model_fields_set`, the field was missing. If the value is `None` and the name is present, the field was null.

```python
from anthropic import Anthropic

client = Anthropic()

response = client.messages.create(
    model="claude-opus-5-6",
    max_tokens=1024,
    messages=[{"role": "user", "content": "Hello"}],
)
if response.stop_sequence is None:
    if "stop_sequence" not in response.model_fields_set:
        print("missing from the response")
    else:
        print("returned as null")
```